A small studio that builds 3D experiences in Unreal is meeting a new client, and the producer wants to know which kinds of projects make sense when live Zoom meetings run inside an Unreal app. The partner-built Zoom plugin for Claude, in Anthropic's knowledge-work-plugins GitHub repository, has an Unreal Meeting SDK skill that names three high-level scenarios for using the Zoom Meeting SDK from Unreal.

The first is a virtual event experience, where an Unreal scene renders a branded environment. The second is industrial remote collaboration, where engineers join a meeting from an Unreal simulation app. The third is a training/education simulation, where learners join through an Unreal experience. The producer can match the client's brief against these three. They are described in `partner-built/zoom-plugin/skills/meeting-sdk/unreal/scenarios/high-level-scenarios.md`.